# How to turn on 30-day retention for one Claude Console workspace

These steps are for an organization with a legacy zero data retention (Legacy ZDR) arrangement that wants to call Covered Models on the Claude API. Covered Models, such as Claude Fable 5.1, need 30-day retention unless the organization qualifies to use them with zero data retention. When the configuration doesn't meet the requirement, a Claude Fable 5.1 request returns a 400 `invalid_request_error` reading "In order to access this model, your organization or workspace must have data retention enabled."

## Before you start

Choose the workspace with care. Retention applies to its requests to every model, including models that aren't Covered Models. The remaining workspaces stay on Legacy ZDR. In the default workspace, retention can extend to requests from people who never chose a workspace.

If your Business Associate Agreement (BAA) covers protected health information (PHI) only when you use ZDR, send no PHI through a workspace that has 30-day retention. To combine PHI with a model that requires 30-day retention, ask Anthropic support or your account team about a separate HIPAA-ready organization, and hold the PHI until they confirm that it's ready.

## Steps

1. Open the Data retention page in the Claude Console at `platform.claude.com/data-controls/retention`.
2. Pick the workspace from the dropdown menu at the top.
3. Select **Standard data retention**. Some organizations, such as those approved for Enterprise Frontier Safeguards, see this option as **Anthropic managed**.
4. Click **Save**.
5. Review and accept the terms in the confirmation dialog box. Retention stays off until you accept.
6. Reload the page and check that the option is still selected. Covered Model requests from this workspace then succeed.